**Migration note: moving a Messages API client to version `2026-10-21`**

Before a Claude Messages API integration adopts API version `2026-10-21`, search its request-building code for three names: `temperature`, `top_p` and `top_k`. From that version onward, a request carrying any one of them is rejected with a 400 error, and switching models does not help, because the rule covers every model.

Staying on an older version is not a full escape. On API versions before `2026-10-21`, these parameters can already produce a 400 error with Claude 4.7 and later models and with Claude Mythos Preview.

| API version | Models affected | Result of sending `temperature`, `top_p` or `top_k` |
| --- | --- | --- |
| `2026-10-21` and later | All | 400 error |
| Earlier | Claude 4.7 and later, Claude Mythos Preview | 400 error is possible |

The fix is the same in both rows: delete the parameters and steer Claude with the prompt. If a setting was there to influence the style of the output, state the desired style in words instead.

After cleanup, a single-turn call in the Python SDK needs nothing beyond a model, a token limit and the messages:

```python
message = anthropic.Anthropic().messages.create(
    model="claude-opus-5-6",
    max_tokens=1024,
    messages=[{"role": "user", "content": "Hello, Claude"}],
)
print(message)
```

Multi-turn code uses this same `messages.create` call, with the earlier `user` and `assistant` turns listed in `messages`, so check those call sites for the three parameters as well.